**Launch or session start: when new install settings arrive**

Launching Claude Desktop on 3P or starting a session triggers a sync. That moment matters to an administrator who has just changed how an organization plugin installs, say by switching it from user-installed to automatically installed. For a plugin in the system-wide `org-plugins/` folder, the edit reaches a user at that next sync. The setting in question is `installationPreference` in the plugin's `.claude-plugin/plugin.json` manifest, whose values are `"available"`, `"auto_install"` and `"required"`.